A bench chemist has more results piling up than she can read, and planning the next round of tests keeps slipping. She asks whether a working lab has used an AI model for this.

The chemistry lab at Charm Industrial has. Charm is a carbon removal company that turns crop and forestry residues into bio-oil for underground storage. Its lab generates thousands of experimental data points that need rapid analysis. According to Anthropic's case study on Charm Industrial, the lab uses Claude for two things: designing experiments and analyzing results faster. The case study lists this under accelerated research and development, one of several ways Charm integrated Claude across its operations, alongside geological research, field support in Slack and marketing automation.